**Changing the spending limit on a job that already exists**

A platform administrator at a game studio started an agent with a tight spending limit, then got approval for five dollars. His plan was to throw the session away and create another with a larger number.

Claude Managed Agents (beta header `managed-agents-2026-04-01`) makes that unnecessary. A session budget is an enforced cap on one session's list cost, and `sessions.update` accepts the same `budget` shape as `sessions.create`. With the Python SDK, `anthropic>=0.121.0`:

```python
import anthropic

client = anthropic.Anthropic()
BETAS = ["managed-agents-2026-04-01"]

client.beta.sessions.update(
    session.id,
    budget={"type": "limit", "max_list_cost": {"currency": "USD", "amount": "500"}},
    betas=BETAS,
)
```

The `amount` is an integer string in cents, so `"500"` means $5.00, and USD is the only accepted currency. The new cap must exceed what the session has already spent. This works only for a session that has a budget: one created without a budget can never gain one.